What instructions is Claude Haiku 5.5 running under when a person talks to it in the Claude apps or on claude.ai? Anthropic makes that text available to read. A developer curious about how the model is set up on those surfaces should look for the Claude Haiku 5.5 system prompt, which is published as the one used on claude.ai and the Claude apps.